**Planning three Claude Code runner containers on one machine. How do I calculate the host size?**

Add up the runners' `--capacity` values first, since a runner counts only its own sessions against that cap. For memory, multiply one session's memory by the total and add what the host's own processes consume. For CPU, multiply one session's CPU request by the total, or use the CPU limit if all sessions should be able to burst simultaneously.

Three runners at `--capacity 2` total six sessions. With the starting values (4 GiB, 2 CPU request, 4 CPU limit), that means 24 GiB plus the host's own use, and 12 CPUs, or 24 for simultaneous bursting. Claude Code self-hosted environments are in public beta on Team and Enterprise plans.